**Can I view a session in the self-hosted Claude Managed Agents console if my app started it through the API rather than the browser?**

Yes, provided your role lets you see it. Select **Sessions** in the console's sidebar, and then select the session. That is how you open any other session, including one that an application started through the API.

Administrators see every session on the self-hosted Claude Managed Agents server. People with the `developer` or `user` role see only sessions that they created under their own sign-in. A session created with the server API key appears only to administrators.